Administering Zoom Phone in a sub account touches many objects: phone sites and their settings, phone roles, monitoring groups, common areas, Zoom Rooms under a Zoom Phone license, directories, private directories, external contacts, setting templates and alert settings. APIs for them, such as Create a phone site, Duplicate a phone role and Add an alert setting, are grouped under one classic Zoom OAuth scope. The scope reference of the Zoom plugin in Anthropic's knowledge-work-plugins repository identifies it as `phone:master`.